**Four mistakes in a draft: repairing a `bedrock-invoke` configuration for self-hosted Claude Managed Agents**

An operator drafted settings to send a self-hosted Claude Managed Agents server's model calls to a model gateway, a service the team runs. The gateway accepts Amazon Bedrock's InvokeModel format and one long-lived key in the `x-api-key` header. The draft had four faults.

**The URL had the wrong shape.** It began with `http://` and named one model in its path. A `bedrock-invoke` URL must be `https://` and end in `/invoke`, with `{model}` marking where the model ID goes.

**A model was missing.** One agent names `claude-sonnet-5`, but `model_map` listed only `claude-opus-5-6`. That map gives the gateway's ID for each model ID an agent can name, and the server refuses any model without an entry. Every value is quoted.

**The key was pasted into the file.** It belongs in an environment variable, and the settings give only that variable's name.

**`send_as` was absent.** Without it, the server sends `Authorization: Bearer <key>`, which isn't the header this gateway reads.

The repaired version:

```yaml
inference:
  provider: gateway
  gateway:
    url: "https://llm-gateway.example.com/v1/model/{model}/invoke"
    format: bedrock-invoke
    # Quote every model_map value.
    model_map:
      claude-opus-5-6: "us.anthropic.claude-opus-5-6"
      claude-sonnet-5: "us.anthropic.claude-sonnet-5"
  credentials:
    supplier: env
    env: { var: LLM_GATEWAY_KEY }
    send_as: { header: x-api-key }
```

This block isn't the full set of options. The gateway has further settings, `streaming` among them, and `inference.headers` is a setting too.